**Q: We want to push a lobby video and a web link into our Zoom Rooms signage library, swap the video file now and then, and clear out old items. What scope do I put on the Zoom app?**

According to the granular scopes reference in the Zoom plugin for Claude (anthropics/knowledge-work-plugins), all of that maps to `zoom_rooms:write:digital_signage_library_contents:admin`, which is also listed with a `:master` suffix. The web link goes through "Add a digital signage URL" and the video through "Add a digital signage image or video". Replacing the file is "Update a Digital Signage image or video file", and removing old items is "Delete a Digital Signage content item". The same scope also covers "Update a Digital Signage content item attributes".